A counter-notice to a DMCA takedown involves consenting to federal court jurisdiction, and a recipient facing only small harm may prefer to avoid that admission and handle the sender through another channel. The cost is that the material is not restored. A bad-faith takedown may still leave room for a claim under §512(f), the provision on knowing material misrepresentations, brought at a time the recipient chooses, though that would be a separate fight. In `/ip-legal:takedown --respond`, from the ip-legal plugin of Anthropic's claude-for-legal repository, this choice is Option D, ignore and let it stand.